Two files named CLAUDE.md play different roles in the setup of Anthropic's `employment-legal` plugin. One is the template at `${CLAUDE_PLUGIN_ROOT}/CLAUDE.md`, which supplies the structure of sections. The other is the finished practice profile at `~/.claude/plugins/config/claude-for-legal/employment-legal/CLAUDE.md`. Turning the first into the second is the job of the `cold-start-interview` skill in the claude-for-legal repository, which scaffolds the profile from the template, writes it to the config path, and makes parent directories where they don't yet exist.